**Q: What should I search for in the Microsoft Foundry catalog to find the Anthropic-hosted listing of a Claude model, as opposed to the Azure-hosted listing?**

Search for the model itself, because separate listings don't exist. In the new Foundry portal, you reach the catalog by selecting **Discover** in the upper-right navigation and then **Models** in the left pane. Every Claude model shows up there exactly once, no matter how many hosting options it supports.

The choice between Hosted on Azure and Hosted on Anthropic comes later, while you configure the deployment. Open the model card, select **Deploy** and **Custom settings**, expand **Model version settings**, and pick the **Model version** whose label matches the hosting you want. Not every model offers both options: Claude Opus 5.6, for example, is hosted on Anthropic only.